A developer is adding a model picker to a code review bot and wants to offer only models that can reason after each file lookup. That ability is interleaved thinking, Claude's thinking between tool calls. On Claude Platform these model IDs support it:

- Fable: `claude-fable-5-2`, `claude-fable-5-1`, `claude-fable-5`
- Mythos: `claude-mythos-5-2`, `claude-mythos-5-1`, `claude-mythos-5`, `claude-mythos-preview`
- Opus: `claude-opus-5-6`, `claude-opus-5-5`, `claude-opus-5`, `claude-opus-4-8`, `claude-opus-4-7`, `claude-opus-4-6`, `claude-opus-4-5-20251101`
- Sonnet: `claude-sonnet-5-6`, `claude-sonnet-5-5`, `claude-sonnet-5`, `claude-sonnet-4-6`
- Haiku: `claude-haiku-5-5`, `claude-haiku-4-5-20251001`

Two entries need separate handling in the picker. Claude Opus 4.5 and Claude Haiku 4.5 interleave only when the request uses the deprecated extended thinking and the beta with header `interleaved-thinking-2025-05-14`.